Add a Telemetry Destination Workspace, the beta Claude API endpoint that puts a workspace on a telemetry destination's workspace list, handles duplicates without making a change. When the workspace in the request is already on the destination's list, the list stays as it was and the API returns the entry that already exists. No second entry for that workspace is created.